**The "both wrong" row on leading control characters**

The output `"01xundefined"` matches nothing that Python's toml 0.10.2 does: given a string starting with a control character, such as `'\x01'`, the original `_dump_str` raises IndexError. The text came from a JavaScript out-of-bounds read, `parts[1]`, whose `undefined` was concatenated into the result. Exact reproduction was the required policy, so the port that emitted it missed its own standard, and row 2 of the run1-toml difference report (Anthropic's code-migration-kit-with-claude-code) received the verdict "both wrong". That port was Translation A, the one that followed the rulebook.